# Design note: telemetry and OpenTelemetry export for Claude Desktop SSH sessions

**Context.** Our developers use SSH remote sessions in Claude Desktop, where Claude Code executes on a remote host. We want those sessions to report to the same OpenTelemetry collector as local Code sessions.

**Collector address.** Claude Desktop passes five export keys to the host: `otlpEndpoint`, `otlpProtocol`, `otlpHeaders`, `otlpResourceAttributes` and `otlpContentCapture`. The exception is a collector whose address is `localhost` on the device, in which case these settings don't reach the host. We will configure a collector address other than `localhost`.

**Service name.** Remote sessions report with the same `service.name` as local Code sessions, so that value alone doesn't separate the two kinds of session.

**Headers.** An `otlpHeadersHelper` executes on the user's device, not on the host, and it does so when the session starts. The remote session holds on to the resulting headers for its whole lifetime. Our helper therefore has to work on the device, and the headers that it returns have to serve the entire session.

**Other keys in the same policy.** The telemetry switches `disableEssentialTelemetry` and `disableNonessentialTelemetry` also apply remotely. So do `disabledBuiltinTools`, `builtinToolPolicy`, `autoModeEnabled` and `disableBypassPermissionsMode`, which govern tools and permission modes. The folder keys `allowedWorkspaceFolders` and `blockReadsOutsideWorkingDirectories` are sent as well, and the host is where both get evaluated.

**Risk.** Most of the policy for local Code sessions applies on the host, but the host's operating system, packages and settings influence the result. In particular, Claude Code managed settings that exist on a host outrank the Claude Desktop policy, the same precedence that local sessions follow. Before rollout, we will record which hosts have such settings.